An administrator named Olu maintains the company's outbound proxy, which strips any request header that is not on an allowlist. A development team wants to pull an agent's history through that proxy, and Olu needs the names of the Anthropic headers to let through.

The team is calling List Agent Versions, a beta Managed Agents endpoint of the Claude API: `GET /v1/agents/{agent_id}/versions`. It accepts three headers, each marked optional:

- `anthropic-version`, a string, such as `2026-10-21`
- `anthropic-beta`, an array of AnthropicBeta values, such as `managed-agents-2026-04-01`
- `anthropic-workspace-id`, a string

Olu adds all three, along with the authentication headers for the team's platform. The example request to `api.anthropic.com` sends the first two plus `Authorization: Bearer $ANTHROPIC_API_KEY`. The example for Claude Platform on AWS also sends `anthropic-workspace-id`, together with `x-amz-security-token` and a SigV4 signature.